Where the Claude Console app for Claude Models on Google Cloud (Anthropic managed) already shows up in the Google Admin console decides which action an administrator takes to allow it. The **Scope** and **Access to Google data** selections match those for a newly configured app, and only the starting point differs. An existing entry under **Configured apps** is edited by pointing to it and clicking **Change access**. A request for access is handled through **Apps pending review**, by pointing to the app and clicking **Configure access**.